**Runtime, network policy and namespace preflight in `cma-dispatcher`**

The preflight of `cma-dispatcher`, which runs CMA sessions in Kubernetes sandbox pods, checks three isolation settings. The SandboxTemplate's `runtimeClassName` must resolve to a RuntimeClass whose handler is `runsc` or `gvisor` (both gVisor) or a Kata handler. The template, in the form the cluster stores it, must carry `networkPolicyManagement: Unmanaged`. The namespace must carry `pod-security.kubernetes.io/enforce: restricted`. These checks hold on both the claim path and the direct path.